A freelance illustrator who is teaching herself to build small web apps clones a workshop repository and opens the design folder, hoping to look through finished mockups. She wonders where the design results are.

In Anthropic's cwc-workshops GitHub repository, phase 2 (`phase-2-planning`) of the "How We Claude Code" workshop sample ships as a prompt only. The prompt lives at `how-we-claude-code/phase-2-planning/PROMPT.MD`, and users run it themselves to reproduce the design explorations. Phase 1, which produces a product spec for a bill-splitting app, is also prompt-only, while phase 3 is the fully built artifact. To get the designs, she runs the phase 1 prompt to produce the spec, and then runs the phase 2 `PROMPT.MD`, which reads that spec. The sample is marked as not maintained and not accepting contributions.